An environment key for Claude Managed Agents looks like `sk-ant-oat01-...` and is generated in the Console, on the page of the self-hosted environment it serves. A self-hosted environment (`config.type: "self_hosted"`) is one whose tools run on your infrastructure. Generating the key is the second setup step: it comes after the environment is created and before a worker is run. The value is set as `ANTHROPIC_ENVIRONMENT_KEY`.